The .well-known metadata path, `/.well-known/oauth-protected-resource`, was not invented by SEP-985. According to that Model Context Protocol (MCP) proposal, created 2025-07-16, MCP already defined the path as a MUST-support location. SEP-985 put it to use as the place where clients look for protected resource metadata when the WWW-Authenticate header gives no location, and the path's prior status is part of why the proposal counted as backward-compatible. The SEP is Final and historical, with the current specification taking precedence.